An analyst at a retail chain feeds a tool's results into a reporting script. The script keeps breaking: some fields were trimmed to keep the output short, and the same value appears under different names from one response to the next.

The fix is described in the Python MCP Server Implementation Guide, part of the mcp-builder skill in Anthropic's anthropics/skills repository. The guide has tools offer two formats, Markdown for people and JSON for machines. For JSON responses it says to return complete, structured data suitable for programmatic processing, to include all available fields and metadata, and to use consistent field names and types.

Trimming belongs to the Markdown format, where the guide says to omit verbose metadata. In JSON mode the tool's author should keep every available field, and each field should carry the same name and type in every response the analyst's script reads.